**Is the `anthropic-version` header mandatory when retrieving Compliance Settings? I assumed it was.**

For the Claude API's Get Compliance Settings endpoint, `GET /v1/organizations/compliance_settings`, `anthropic-version` is an optional string header. The endpoint returns whether the Compliance API is enabled for your organization, and it accepts the version header without requiring it.

Anthropic's example requests do include it, with the value `2026-10-21`, both for the Claude API and for Claude Platform on AWS. A Claude API request that sends the header looks like this:

```bash
curl https://api.anthropic.com/v1/organizations/compliance_settings \
    -H 'anthropic-version: 2026-10-21' \
    -H "Authorization: Bearer $ANTHROPIC_API_KEY"
```